# Troubleshooting: An MCP Client and Server Disagree About a Tool Schema

**Symptom.** A Model Context Protocol (MCP) client fails to validate a tool's `inputSchema` or `outputSchema` that the server considers valid.

**Possible cause.** The two sides may assume different JSON Schema dialects. SEP-1613 (created 2025-10-06, status Final) addressed this by making 2020-12 the default when `$schema` is absent.

**Check the SDK.** SEP-1613 reported that the Go SDK had completed an explicit 2020-12 implementation. It noted that SDKs other than Go and Python might need updates, though it expected straightforward or out-of-the-box options. That report dates from the proposal, which does not reflect later protocol changes.

**Check the declared dialect.** A server using a non-default dialect must declare it. A schema that assumes draft-07 can add this field during migration:

```json
{ "$schema": "http://json-schema.org/draft-07/schema#" }
```

**Check the validator.** If the failure involves `oneOf` or `anyOf`, look at how the client parses them. Concern about their parsing complexity came up in the discussion of SEP-1330, a proposal on elicitation enum schemas, and SEP-1613 acknowledges it. Both are standard JSON Schema features that mature validator libraries handle well, so a well-tested library helps an implementation weigh compliance against its parsing needs. SEP-1613 advises choosing a well-maintained validator library and updating it as with any dependency.

**Did the new default add a security risk?** SEP-1613 found no specific security implications in it. The proposal described a minor security gain: with less ambiguity, implementations behave more predictably and validation mismatches become less likely.